**Interactive maps inside a Claude conversation**

Showing an interactive map directly in a conversation is one of several geospatial tasks Claude can perform with the right server connected. The others are running a spatial analysis, creating a map or editing one, and building an analytical workflow and running it. According to the Claude marketplace listing for CARTO, "The Agentic GIS Platform", all of these become possible through the CARTO MCP Server (MCP is the Model Context Protocol).